Marisol runs the website for a small yoga studio and has added live online classes to it. On her first test, the meeting opened across the whole browser window while her site's header and class schedule were still on the page. She wondered whether she had broken the layout.

She had not. Marisol was using the Client View of the Zoom Meeting SDK for web, which is Zoom's full-page meeting interface. The `build-zoom-meeting-sdk-app` skill, part of the partner-built Zoom plugin for Claude in the anthropics/knowledge-work-plugins repository, states this directly: "Client View takes over full page. Hide your UI."

Because Client View occupies the entire page, the host app should get out of the way when the meeting starts. The skill does this by adding a `meeting-active` class in the `ZoomMtg.init` success callback and hiding the app with CSS keyed to that class.